When a Claude Enterprise administrator uploads a Plugin through the Claude Plugins API and names no destination, the Plugin lands in the organization's library marketplace. That marketplace is organization-owned, is `manual`, and comes into existence the first time it is used. To pick another destination, the Create Plugin request (`POST /v1/organizations/plugins`) passes an ID prefixed `marketplace_` in `marketplace_id`. A marketplace that synchronizes its Plugins from a repository does not qualify, because the target has to be an organization-owned `manual` one, where Plugins are uploaded.